**Which headers does Get Skill Version accept on the Claude API?**

Two headers are defined for `GET /v1/skills/{skill_id}/versions/{version}`: `anthropic-version` and `anthropic-workspace-id`. Each takes a string, and each is optional. A typical value for the first is `anthropic-version: 2026-10-21`. The second appears, for example, in calls to Claude Platform on AWS, written as `anthropic-workspace-id: $ANTHROPIC_AWS_WORKSPACE_ID`. Authentication is handled separately from these two. The call to `api.anthropic.com` below sends `anthropic-version`, omits the workspace header, and passes the API key as a bearer token.

```bash
curl https://api.anthropic.com/v1/skills/$SKILL_ID/versions/$VERSION \
    -H 'anthropic-version: 2026-10-21' \
    -H "Authorization: Bearer $ANTHROPIC_API_KEY"
```